The `/ip-legal:invention-intake` skill, from the ip-legal plugin in Anthropic's claude-for-legal repository, weighs the competitive landscape when it screens an invention disclosure for strategic value. It separates two kinds of landscape. In patent-heavy ones, such as semiconductors and pharmaceuticals, its guidance is to "file early or lose the race." In patent-light ones, such as many open-source-heavy software segments, it says a company can sometimes skip patenting entirely and spend the money elsewhere.